By default, the service bridging Linear and Claude Managed Agents in anthropics/claude-quickstarts serves only the first Linear workspace that installs it. Moving it to another workspace takes deleting `.linear-tokens.json` and running the install again. Fixing the choice in place, or serving several workspaces, takes their organization IDs, which the server writes to its log at every install. Those IDs go, separated by commas, into `LINEAR_ALLOWED_ORG_IDS`.